**Q: When I load up a sprint in Canopy, is anything supposed to tell me I've taken on too much work?**

Yes. Canopy is the JIRA-like app specified in `prompts/canopy/BUILD_PLAN.md` in Anthropic's archived repository `anthropics/riv2025-long-horizon-coding-agent-demo`. Its sprint planning view includes capacity planning, expressed as the story points available. It shows points committed versus capacity along with the sprint's issue count, and it gives a warning if the sprint is over capacity.

To fill the sprint, the plan has you filter the backlog by epic, label and so on, then drag issues from backlog to sprint or bulk add the selected ones. Auto-assign based on component ownership is also listed. The "Start Sprint" button sets the sprint's status to active.